A freelance translator has wired a Discord bot into Claude Code and wonders whether strangers could start messaging it privately. She added it to a busy hobby community because that was the server she had open.

The Discord plugin in Anthropic's claude-plugins-official GitHub repository, under `external_plugins/discord`, connects a Discord bot to Claude Code through an MCP server. Discord permits direct messages only between accounts that have a server in common, so the place where the bot is installed decides who can DM it. In a public community, every member can open a DM with the bot. When the bot sits in just one private server, only the members of that server can reach it. If the translator wants a smaller set of possible senders, a single private server gives her that, and the hobby community does not.